Safety data for a second customer lands in the first customer's bucket, under the first customer's key, if a company on Claude Platform recycles an Enterprise Frontier Safeguards workspace and its user profile. No setting lets the company swap out or clear the customer once the workspace exists. The permanent choice is made during creation, through the Console option **Use this workspace exclusively for one of your customers** or the Admin API field `user_profile_id`.